Which tool is it, is it waiting, and how is it addressed in an answer? A Java client of Claude Managed Agents asks those three things about an agent's tool call. It prints `call.name()` for the first, tests `call.evaluatedPermission()` for the second, and puts `call.id()` into the confirmation for the third. All come from the `call` that the Anthropic Java SDK (beta namespace) yields through `event.asAgentToolUse()`. Here `confirm` and `approve` are application code that send and decide the answer.

```java
var ask = Optional.of(BetaManagedAgentsAgentEvaluatedPermission.ASK);
var call = event.asAgentToolUse();
System.out.println("\n[Using tool: " + call.name() + "]");
if (call.evaluatedPermission().equals(ask)) confirm.accept(call.id(), approve(event));
```